Staying coherent through an extended conversation, and coping with a lengthy and complex prompt, both depend on how much text a language model can reference while it writes. More room supports such prompts, and less room might limit them and might weaken coherence. This capacity is separate from the training corpus and is described as the model's "working memory." The term for it is the context window.